**Safety and Other Assessments in the FDA Clinical Protocol Template**

The clinical-trial-protocol skill in Anthropic's anthropics/healthcare GitHub repository bundles an FDA clinical protocol template. It is a suggested format for Phase 2 and 3 trials run under an Investigational New Drug (IND) or Investigational Device Exemption (IDE) application. Section 8.2, "Safety and Other Assessments," is where the writer lists and describes every study procedure and evaluation that monitors safety and supports understanding of the study intervention's safety. Procedures done for other purposes, such as screening, eligibility and enrollment, belong there too.

Because screening is covered, Section 8.2 asks for the order of events during screening and any decision points on participant eligibility. It asks for the window before enrollment in which screening procedures must be performed, giving "within 28 days prior to enrollment" as an example. A separate screening protocol, if one is developed, needs an account of how it will identify participants. Special conditions to be achieved during enrollment and/or initial administration of the intervention are discussed as well.

Ten kinds of assessment may be included, as applicable: physical examination; vital signs; electrocardiograms (EKGs); radiographic or other imaging; biological specimen collection and laboratory evaluations; special assays or procedures; counseling procedures, including dietary or activity considerations; assessment of study intervention adherence; questionnaires or other instruments for patient-reported outcomes, such as a daily diary; and assessment of adverse events.

The discussion stays at a high level, and detail can be provided in a MOP or SOP, the companion documents that carry fuller procedural instructions. Visit-by-visit timing is captured in Section 1.3, Schedule of Activities (SoA), so time points need not be repeated. Writers also note approaches that decrease variability, such as centralized laboratory assessments, and indicate where appropriate that qualified personnel will perform the procedures.